`url_not_allowed` is the name that appears in the result content when a `web_fetch` call in Claude Managed Agents targets a URL outside the tool's domain list (`allowed_domains` or `blocked_domains`). The agent receives this as an error result, and the `agent.tool_result` event carries `is_error: true`. `web_search` handles the same situation differently at run time: results that fall outside its list are silently omitted.